Step 1 of the Clinical Trial Protocol skill in Anthropic's anthropics/healthcare repository, the research step, lists two prerequisites. The required file is `waypoints/intervention_metadata.json`, which holds the description of the intervention being studied. The required tool is the ClinicalTrials.gov MCP Server. Both are listed as required for this step, which researches similar clinical trials, FDA guidance documents and published protocols.